Python code that needs to reach Claude, a family of models able to understand images as well as text, does so through the library that Anthropic officially provides. In the Claude Cookbook's MongoDB tutorial on retrieval-augmented generation (RAG), published March 6, 2024, this is the dependency that gives the tech news chatbot access to a language model, and a Claude API key is among the prerequisites. The package name to install is `anthropic`.